Alpha until March 31, 2025, beta from that day, and stable from May 22, 2025: this timeline belongs to one of Anthropic's client libraries for the Claude API. A developer adopting it in April 2025 was working with a beta, and one adopting it after May 22 could use the first stable release. The library was the Go SDK.